**Limiting skill usage to one product surface**

To see skill usage for a single surface, such as only Cowork or only Claude Code, a Claude Enterprise organization passes that surface's identifier to `GET /v1/organizations/analytics/skills` in the Claude API, using a `read:analytics` key. The identifiers are `chat`, `claude_code`, `cowork`, `office_agent` and `chat_cowork_unified`, and the last one works only where Chat and Cowork unified is available. Whichever is chosen becomes the value of the `product` dimension in a `filter[]` entry.

```http
GET /v1/organizations/analytics/skills?date=2026-03-02&filter[]=product:cowork
```